Two operations, Attach Bundle and List Bundle Targets, return the identifier of a Bundle's attachment to Slack, known as a Bundle Target. That value begins with `btgt_` and identifies the attachment; the Slack channel or Slack workspace on the other end has an identifier of its own, which is never this one. In the Anthropic Terraform provider, the `btgt_` value is what the `anthropic_beta_claude_tag_bundle_target` data source takes as its `target_id` argument and reports in its read-only `id` attribute.